`user_profile.enforcement_action_opened` is defined to trigger when Anthropic opens an enforcement action (a restriction or ban) on a user profile. Its counterpart, `user_profile.enforcement_action_resolved`, is defined to trigger when an action ends, either because Anthropic resolves it or because its `expires_at` time passes. Deleting a profile also ends its open actions, but without a resolved event. Both types belong to the Claude API's organization webhooks beta, and Anthropic doesn't send them because delivery isn't live.